**Q: claude.ai says "Couldn't reach the MCP server," so this has to be a network outage somewhere, right? My server is up.**

Not necessarily. The wording suggests a network failure, but Claude shows that message whenever it can't complete the connection handshake with an MCP server being added as a connector. A running server can still trigger it. One cause is a hostname that resolves to a private IP address, in which case Claude refuses the connection without sending a request. Another is a firewall or web application firewall (WAF) that blocks traffic from Anthropic before your application sees it. A failed OAuth discovery can also surface under this message even though the MCP endpoint is reachable. Start with DNS resolution, then check the firewall.